**Capabilities listed in the run1-webshop `STACK.md`**

The fictional run1-webshop `STACK.md` in anthropics/oncall-kit maps seven on-call capabilities to the connections or channels that supply them. `metrics` is bound to the Grafana connection, `logs` to CloudWatch Logs, `pager` to Opsgenie and `code` to GitHub. `alert-channels` points to #payments-alerts and #checkout-oncall, `deploys` to the #releases channel, and `incidents` to threads in #checkout-oncall. These particular tools and channels belong to the invented web shop.